**Part of a plugin does not load**

Beatriz writes a Claude Code plugin for her agency's web developers. To avoid duplicating files, she placed several links inside the plugin's folder. A colleague on a newer version reported that some pieces seemed to be missing, and Beatriz began comparing folders by hand to work out which.

The `claude plugin validate` command is the better tool. Claude Code 2.1.325 (November 13, 2026) changed plugin loading to skip some unsafe paths and links in a plugin's folder, and changed `claude plugin validate` to report them. Beatriz runs the command on her plugin with 2.1.325 or later and reads what it flags. If her links are among the unsafe ones, the report names what loading would skip, and she can restructure those entries before sharing the plugin again.